# How to run and chart the Level 3 evaluation of the Cookbook RAG pipeline

These steps apply to the Python notebook in the July 2024 Claude Cookbook guide "Retrieval augmented generation". Its Level 3 pipeline adds re-ranking with Claude to summary indexing, and it needs API keys from Anthropic and Voyage AI.

**1. Budget the time and tokens.** The end-to-end evaluation, which grades final answers, covers 100 questions. The recorded run used Claude 3 Haiku to generate and Claude 3.5 Sonnet to judge, and it finished in 10:31, roughly 6.3 seconds per question. A full run may hit rate limits, depending on your usage tier. Skip the end-to-end eval if you want to conserve tokens.

**2. Run the evaluation and collect its files.** Three are saved:

- `evaluation_results_level_three.json`
- `evaluation_results_detailed_level_three.csv`
- `evaluation_results_level_three.png`

**3. Check the printed retrieval metrics.** For reference, the recorded run reported average precision 0.4367, average recall 0.6933, average F1 0.5359 and average Mean Reciprocal Rank (MRR) 0.865. Expect other absolute values when you use current models.

**4. Put all three pipelines in one chart.** `plot_performance` is the notebook's own helper function, so it must already be defined in your session. Call it with a results location, the three pipeline names and a color for each:

```python
plot_performance(
    "evaluation/json_results",
    ["Basic RAG", "Summary Indexing", "Summary Indexing + Re-Ranking"],
    colors=["skyblue", "lightgreen", "salmon"],
)
```

The names correspond to Levels 1, 2 and 3 of the guide, which lets you see what each added technique changed.